`email_hash` and `name_hash` are two optional fields of `external_user_details` on a Claude API user profile. The first is a hash of the entity's email address and the second is a hash of the entity's name. The platform computes both, and each must be 1 to 255 characters long. Anthropic treats the values as opaque strings and does not prescribe which hash function the platform uses.